Necessary cookies are the cookies on Anthropic's websites that deliver the basic functionality of Anthropic's Services. Their purposes include authentication, security and site preferences, and the cookie opt-out preference counts as one of those site preferences. A visitor cannot refuse necessary cookies. This sets them apart from Anthropic's analytics and marketing cookies, which are not needed to deliver the Services.